The platform engineer at a recipe-app startup has the identity provider's "new application" form open. Her goal is to let developers sign in from their shells to the company's self-hosted Claude Managed Agents server, and the form asks for an application type, a grant and a redirect address.

Terminal login, which lets developers use the `ant` CLI under their own identity, needs a native application, also called a "public" application. She registers it with three properties:

- No client secret
- The authorization code grant with PKCE
- The redirect URI `http://127.0.0.1/callback`

The redirect URI is the one item that varies, because some providers need a different one. Microsoft Entra ID takes `http://localhost/callback`. A provider that requires the port in the URI takes a fixed port, such as `http://127.0.0.1:8123/callback`. In both cases developers add a `-listen` flag to the `cma-server-admin login` command.